**Briefing: the Dovetail plugin on the Claude marketplace**

Dovetail is a plugin listed on the Claude marketplace at claude.com/marketplace/plugins/dovetail. It connects a user's customer intelligence to Claude. The listing states its purpose in two lines. Its tagline reads "Turn scattered feedback into decisions grounded in customer evidence," and its description reads "Connect your customer intelligence to Claude and put real customer data behind every answer." Both lines are the listing's own claims about the plugin. An "Add to Claude" link on the listing opens in a new tab.

The plugin provides nine tools, and their names can be sorted by the subject that each one mentions.

Three names refer to insights:

- `get_project_insight`
- `get_insight_content`
- `list_project_insights`

Another three refer to data:

- `get_project_data`
- `get_data_content`
- `list_project_data`

The remaining three each name a different subject, which are highlights, projects and the workspace:

- `get_project_highlights`
- `get_dovetail_projects`
- `search_workspace`

The insight group and the data group follow the same naming pattern. Each has one name that starts with `list_project_`, one that starts with `get_project_` and one that ends in `_content`. The word "insight" is singular in `get_project_insight` and `get_insight_content` and plural in `list_project_insights`. Of the nine tools, `get_dovetail_projects` is the only one whose name includes the word Dovetail.